**Case study: telling a tutoring assistant that the exam timer has started**

An online tutoring product runs long conversations on the Claude API from a Python backend. Partway through a session the platform learns things that the model should treat as coming from the operator, such as the start of a timed exam. The team delivers them as mid-conversation system messages: `role: "system"` entries in `messages`, which hold operator authority on the models that support them and draw a 400 from the rest.

The request keeps the fixed tutoring prompt in a cached `system` block and adds the new state at the end:

```python
response = client.messages.create(
    model=MODEL_ID,  # must support mid-conversation system messages
    max_tokens=16000,
    system=[{"type": "text", "text": STABLE_SYSTEM, "cache_control": {"type": "ephemeral"}}],
    messages=history + [
        {"role": "user", "content": user_message},
        {"role": "system", "content": "Exam timer started - give hints only."},
    ],
)
```

A mode switch like "Terse mode enabled - keep responses under 40 words." occupies the same slot.

Timing shaped the design, because timer events do not wait for the student to type.

- An event that fires before the first student message cannot be inserted at once, since a system entry may not be `messages[0]`.
- An event that fires after an ordinary assistant reply is also held. The entry ahead of a system message must be a user message or an `assistant` message ending in server-tool use.
- Held events are queued and attached behind the next user message.
- When history is saved, the assistant's reply is stored straight after the system entry, as only an `assistant` turn or the end of the list may follow it.